Two colleagues building a board-game rulebook viewer send Claude the same 1075×1520 px page scan and ask where the setup diagram is. One person's box fits the scan; the other's comes out too small and shifted toward the top-left. They were calling models on different resolution tiers.

The scan costs 2,145 visual tokens, computed as `⌈width / 28⌉ × ⌈height / 28⌉`. A standard-tier Claude model has a budget of 1,568 tokens, so it reduces the page to 924×1307 and reports pixels in that smaller image. Both sides being shorter than the 1,568 px edge limit does not prevent this. A high-resolution-tier model allows 4,784 tokens, keeps the scan as it is, and returns coordinates that apply straight to the original.

The viewer should therefore look up the model's tier first. On the standard tier, it either resizes the scan to 924×1307 before uploading or rescales the returned boxes.